**Testing a gateway config file without starting the gateway**

Marek, a platform administrator, edits the configuration for his company's Claude apps gateway. His only test so far has been to start the whole service and watch whether it comes up, which is slow when he just wants to catch a mistake in the file.

Claude Code 2.1.334 (December 1, 2026) added a check for this purpose. It examines a gateway config file without starting the gateway:

```
claude gateway --config <file> --check config
```

Marek replaces `<file>` with the path to his config file and runs the command after each edit.

The same release also changed the order of a real start: the gateway now reports a bad managed policy before it connects to Postgres. When Marek does launch it, a policy problem surfaces ahead of the database connection.